By mid-afternoon, a bike-share operator's rebalancing agent pays for uncached input on almost every turn. It mixes quick dock-status lookups with slow route optimizations, and it relies on automatic cleanup of old tool output.

The cleanup is tool result clearing, the `clear_tool_uses_20250919` context edit on the Claude Messages API. The optimizations use async tools: the app answers them first with `status: "running"` and sends the outcome later. Clearing leaves every async call and all its results in place, even after the call has ended. Those results can hold the prompt over an `input_tokens` trigger, which is the default. Each new ordinary result, such as a dock lookup, can then cause an older one to be cleared, and each clearing invalidates the prompt cache.

Set `clear_at_least` so that clearing happens in larger batches, and don't expect the optimization results themselves to be removed.